**Seeing skipped MCP entries and nested subagents in headless Claude Code**

A program that reads Claude Code's headless stream-json output gained two kinds of visibility in version 2.1.219. It can follow subagents spawned at depth 2 and beyond, each identified by its spawning Agent `tool_use` id, provided that `--forward-subagent-text` is set. It can also learn which MCP server entries passed with `--mcp-config` were skipped by config validation. In a terminal run, this problem shows as a startup warning; in stream-json, the init event lists the skipped entries under `mcp_server_errors`.